**Deciding how a Claude Code hook reports its result**

Before writing a hook script for Claude Code, settle on how it tells Claude Code what to do, and keep to that choice throughout the script. If a plain block-or-silence signal is enough, let the exit code carry it. If the hook needs structured control, have it print a JSON object on stdout and exit 0. Mixing the two in a single hook is not the recommended pattern: the guidance is one approach per hook, either exit codes alone or JSON output.